A Claude Code version older than v2.1.198, a sign-in that is not a Claude Pro, Max, or Ultra subscription, a connection that does not go directly to the Claude API, or an organization covered by a zero data retention or HIPAA agreement: any single one of these keeps Claude Code from sending its internal error messages and stack traces. Only when none of them is present is Claude Code error reporting turned on.